The User consent tab of a Claude application in Microsoft Entra lists permissions granted to individual users of Claude's Microsoft 365 connector. These individual grants stay in place after a tenant-wide revoke, and removing them takes Microsoft Graph or PowerShell. Tenant-wide permission changes for work or school accounts therefore reach everyone in the organization except people who hold permissions granted to them individually.